The IT group at a consulting firm maintains a ledger of which plugins Claude has in Slack, built by replaying change events. One event clearly concerns plugins but doesn't say which, and the ledger treated it as no change.

For Claude Tag (API in beta, limited to Claude Enterprise organizations), plugin edits to a Bundle record `ccr_agent_proxy_profile_updated` in the Activity Feed, with `plugin_ids` in `updated_fields`. The fields `plugin_ids_added` and `plugin_ids_removed` identify the plugins, at most 100 apiece.

Before using them, the ledger has to see whether `plugin_ids_incomplete` has a value at all. When it has none, the event doesn't name the plugins that changed, so the ledger should not read it as "nothing happened" and can fetch the Bundle's plugin list. A value of `true` is a separate warning that the two lists might omit plugins.